**Q: Upgraded the Go SDK. `external_id` and `trust_grants` are gone from beta user profiles. Replacements?**

A: Version 2.19.0 of the Anthropic Go SDK (anthropic-sdk-go), released on 2026-12-07, removed three fields from the beta user profiles resource. Each has a replacement:

| Removed | Use instead |
|---|---|
| `trust_grants` (and its type) | `programs` |
| `external_id` | `external_user_details.reference_id` |
| `external_user_onboarded_at` | `external_user_details.onboarded_at` |

The last two values moved under `external_user_details`, so read them from that nested object. Since the type behind `trust_grants` was removed along with the field, update any code that names the type as well. In that release the beta resource took on the fields of the generally available resource, plus `policy_attestations`.